The memory entry `tessaro.md`, sample data in the Deal Desk workshop for Claude Managed Agents, ends with a lesson from the fictitious Tessaro Controls deal, closed in 2024 at 8.9x EV/EBITDA. It reads: "when management retention is contractually locked AND channel overlap is provable in diligence, lean PURSUE even at top-of-range multiple." The two conditions are joined by AND, so the lesson applies only when both hold. In the invented deal, the founder stayed 18 months and the channel overlap with the platform was real.